A weekly list of the top 10 decisions to make is what one revenue leader said Claude feeds back to him through workflows his team built with Claude Code. In his account, "the dots between sales, product, marketing, and CS connected themselves," with CS meaning customer success. The speaker was Franz-Josef Schrepf, who serves as Head of Enterprise Revenue and Partnerships at OpusClip, an AI video clipping platform whose team moved from Claude Opus 4.5 to 4.6.